Imagine a job that loops over a Claude Enterprise organization's member list and signs each person out through the Admin API's beta endpoint `POST /v1/organizations/users/{user_id}/sign_out`. It fails on the primary owner. No one in the organization, by API or from the Members page, is able to sign that person out; they do it themselves in their claude.ai account settings. The job sees status 400 for that member, and the error code in the response is `cannot_sign_out_primary_owner`.